A project tag key that takes any value still refuses the archived values on its list, with one exception: a project that already holds such a value may keep it. In other cases the caller has to pick a different value. In the Claude API's beta, this rejection arrives as HTTP 400 with the code `tag_value_archived` and a `details` object of type `BetaTagValueArchivedErrorDetails`.

```
error_code: "tag_value_archived"
```